An agent update in Claude Managed Agents creates a new version on one condition: the update has to change the agent. The agent is the stored, reusable object that defines a model, a system prompt and tools. Replacing the system prompt "You are a helpful coding assistant." with "You are a helpful coding agent. Always write tests." is such a change, so it results in a new version. In the Java SDK, updates go through `client.beta().agents().update(...)` in the beta namespace.